**Pairing session: giving a custom tool its first policy**

Dana, new to Claude Managed Agents (beta), asked Marcus where a permission policy for a custom tool is written.

Marcus said it goes in the tool's own definition, as a `permission_policy` key at the same level as `name`, `description` and `input_schema`. The definition is one item in the `tools` list when the agent is created. He typed it with the Python SDK:

```python
agent = client.beta.agents.create(
    name="Support Agent",
    model="claude-opus-5-6",
    tools=[
        {
            "type": "custom",
            "name": "add_ticket_note",
            "description": "Add an internal note to one support ticket and return the note ID.",
            "input_schema": {
                "type": "object",
                "properties": {
                    "ticket_id": {"type": "string", "description": "The ticket ID"},
                    "note": {"type": "string", "description": "The text of the note"},
                },
                "required": ["ticket_id", "note"],
            },
            "permission_policy": {"type": "auto"},
        },
    ],
)
```

Dana wanted to shorten the description to "Ticket helper." Marcus objected. With `auto`, the server determines whether a call is allowed, denied or passed to you for approval, and for a custom tool it relies on the name and description. The sentence therefore has to say what the tool alters, which here is one ticket gaining an internal note.

She asked whether they could deploy right away. Two things came first, he answered. Their application is what executes a custom tool, so it had to look at every call's outcome and act on it. Code that skips this step can run a denied call, or one whose approval is still pending. They also had to move to the latest SDK version, because tool runners and environment workers from older releases can execute denied calls as well.

Dana mentioned that another service was written in Go. The field is `PermissionPolicy` there and in C#, Marcus said, and `permissionPolicy` in Java and PHP.